# True or false: six claims about Claude Platform

**"Using cached content costs extra to keep it alive."** False for the default lifetime. Prompt caching reuses a cached prompt prefix from a recent request to reduce processing time and cost. The default cache lasts 5 minutes, and every use refreshes it at no extra cost. A 1-hour lifetime exists and carries a higher cache write price.

**"Retrying a refused request on a different model means paying the cache write again."** False with fallback credit. The retry is billed as if the conversation had been on the new model from the start, so the prompt-cache write is not charged twice.

**"A one-turn instruction keeps costing input tokens for the rest of the chat."** False for a turn-scoped system message. It applies until the next user message and then stays in the history, rendering nothing and costing no input tokens. It is a variant of the mid-conversation system message, which adds an instruction partway through without altering the top-level system prompt or the cached prefix before it.

**"Fast mode always multiplies output speed by 2.5."** False. The figure is up to 2.5 times more output tokens per second, it holds for supported models, and fast mode has premium pricing.

**"Claude is usable beyond English."** True. It works in many languages, and its performance in them is strong relative to English.

**"Data residency covers only storage."** False. Workspace geo controls where data is stored at rest, and inference geo controls where model inference runs.